Console Admin API keys gain only part of the sensitive actions in the Claude Admin API when **Allow API keys to perform sensitive actions** is on. Three groups stay out of reach: setting a workspace's External Storage or human review, changing OpenTelemetry destinations or the workspaces they cover, and sending `data_controls` requests. The reason is ownership, since this kind of key is tied to neither a user nor a service account.